The CrowdStrike Falcon Foundry plugin for Claude, according to its marketplace listing, enforces platform-specific patterns that are difficult to learn from documentation alone. One mechanism is a CLI guard hook, a check that validates commands. It is meant to prevent common failures, such as a missing `--no-prompt` flag or directories created manually in a way that bypasses the app's manifest.